**Q: What does the Claude Agent SDK's `setMcpServers()` reject? I'd like to sanity-check my configs before calling it.**

The method validates each `McpServerConfig`, the type describing one MCP (Model Context Protocol) server, and can report five errors:

- `"command" must be a non-empty string`
- `"args" must be an array of strings`
- `A remote server needs a "url" string`
- `A "url" needs "type": "http" or "sse"`
- `Unsupported "type"`

For a pre-check, confirm that `command` is a string with something in it and that `args` is an array containing only strings. A remote server must have `url` as a string, and a `url` must be paired with `type` set to `"http"` or `"sse"`. A `type` value that the method doesn't support produces the last error.